# Troubleshooting: A Change to the MCP Specification Cannot Be Merged Before Release

**Symptom:** A pull request against the Model Context Protocol (MCP) specification is held back in the final months before a release.

**Likely cause:** The release has passed one of its two freezes. What can still be merged depends on which one.

## After soft freeze (2.5 months before release)

Soft freeze closes review and fixes the release scope. Any SEP (a proposal for the MCP specification) that is part of the release must already be Final and merged. Check the frozen scope and the list of deferred proposals, both of which release managers publish at this milestone.

From soft freeze until hard freeze, three kinds of change can be merged, and only within the frozen scope: bug fixes, polish and clarifications. If the pull request adds a new feature or substantially redesigns something, it moves to a later cycle.

## After hard freeze (1 month before release)

From this point the specification accepts critical fixes only. A change qualifies in one of two ways:

- It addresses a critical security vulnerability.
- It addresses a defect in correctness or interoperability that blocks the release.

A qualifying fix goes through the critical fix procedure, and more than half of the Core Maintainers must approve it in a recorded vote. That vote is required for each fix.

## Example diagnosis

A clearer wording for an in-scope feature can be merged 2 months before release. Three weeks before release the same edit cannot be merged, because it is a clarification and not a critical fix.